Before shipping an app that lets people sign in with Claude, a team should weigh two cautions: the feature might not suit production use, and endpoints, parameters, and behavior can all change during the beta. The software is prerelease. It is offered under the team's agreement with Anthropic, for example the Commercial Terms of Service, together with the Service Specific Terms. Anthropic's term for this status is Beta Service.